Some organizations already hold a commitment with a cloud provider, want Claude usage on a consolidated cloud bill, or have specific compliance requirements to meet. For them, Claude can be accessed within AWS, Google Cloud, or Microsoft Azure, tied into that provider's billing and identity and access management (IAM). These options are the cloud platform APIs for Claude. Before choosing one, a developer should check its feature list, because platforms differ in which features they offer and when.